**The cause sits in another category**

A developer reports that `/loop` no longer works in Claude Code and that a connector he added himself is unavailable. His administrator has read every row in the Claude Code category of the admin portal and found nothing that explains either problem.

In Claude for Government, settings in other **Config** page categories also govern Claude Code. **Scheduled tasks**, under Product availability, is On by default, and turning it off also turns off scheduling in Claude Code, such as `/loop`. **Member-added connectors**, on the **Connectors** card under Integrations, decides which other connectors members can use in Claude Code beyond web search and the ones the administrator adds: **None** (the default), **Only these** with an **Allowed connectors** list, or **Any connector**. The administrator should check those two settings.